The dynamic workflows setting of a Claude Managed Agents (beta) agent, the `workflows` member of its `multiagent_20261001` block, is copied into a session at the moment the session is created. From then on the session uses its copy. A later `agents.update()` that changes the setting, such as one sending `workflows: {"type": "disabled"}`, has no effect on sessions that already exist.